An international expansion project keeps moving between sessions, so the tracker file that lists its items can fall behind what has actually happened. Bringing that tracker back to the current state means working out what has become unblocked, spotting overdue items and naming what to tackle next. In Anthropic's claude-for-legal repository on GitHub, the employment-legal plugin assigns this job to a skill called `expansion-update`, which is meant for in-progress projects where work has happened since the previous session.